**Q: I turned on `mcpFileMentionsEnabled`, but typing @ lists no files. Why?**

In Claude Desktop on 3P, that key (20.12914.0 or later) lets users pick a file from their own Google Drive or Box after typing @ in a chat or task. Two other settings keep files from being listed even when it's on:

1. `mcpPersistentAlwaysAllowEnabled` is `false`. No file is listed while it has that value.
2. The `toolPolicy` in the Drive or Box server's entry, which sets each tool to `allow`, `ask`, or `blocked`, has the server's search tool at `ask` or `blocked`.

Also confirm that the service has an entry in `managedMcpServers`. On the Enterprise Admin Console, the setting has no effect in a HIPAA-ready organization.